A path can be a valid string under a tool's schema and still point outside the project through `..`, an absolute location or a symlink. Python code running Claude API file tools treats it as untrusted: it joins the path to a resolved root and resolves the result. An escape is answered with an `is_error: True` `tool_result`; otherwise the tool receives the resolved `str(target)`. The deciding test is `target.is_relative_to(ROOT)`.

```python
from pathlib import Path

ROOT = Path.cwd().resolve()
target = (ROOT / args["path"]).resolve()
if not target.is_relative_to(ROOT):
    tool_results.append({"type": "tool_result", "tool_use_id": block.id, "is_error": True,
                         "content": "path escapes the project root"})
```